`web_search_20260318` enables web search with dynamic filtering (code filters results before they reach the context window) using just two keys, `type` and `name`. This Messages API call in the Python SDK uses `claude-opus-5-6`:

```python
client = anthropic.Anthropic()

response = client.messages.create(
    model="claude-opus-5-6",
    max_tokens=4096,
    messages=[
        {
            "role": "user",
            "content": "Search for the current prices of AAPL and GOOGL, then calculate which has a better P/E ratio.",
        }
    ],
    tools=[{"type": "web_search_20260318", "name": "web_search"}],
)
print(response)
```

The `tools` list has a single entry, since the API provisions the code execution that filtering needs.